During an access review, the maintainer of a crossword-hint generator notices that a neighbouring service, `my-service-account-2`, can call the Claude API although nobody granted it access.

The cause is one missing character in a Workload Identity Federation rule. The generator authenticates with a JWT-SVID, a short-lived token from Idira Secure Workload Access that carries its SPIFFE ID (the workload's identifier). The rule's `subject_prefix` decides which IDs are accepted, and a value that ends in `*` admits every workload whose ID starts with that prefix.

```
Too broad: spiffe://prod.example.com/k8s-nodegroup/ns/my-namespace/sa/my-service-account*
Correct:   spiffe://prod.example.com/k8s-nodegroup/ns/my-namespace/sa/my-service-account/*
```

Without the `/`, the first value also matches `my-service-account-2`. Putting the `/` before the `*` closes that gap. The corrected value still lets in every workload whose ID begins with it, so the wildcard belongs only in rules where part of the ID changes.